**Worked example: what higher effort bought on Claude Fable 5.1 and Claude Fable 5.2**

Effort is a per-request choice on the Claude Platform that trades cost for intelligence. Suppose a team is deciding whether its research agent should run at `low`, `medium` or `high`. Anthropic's DeepResearch Bench II runs on the Messages API offer a reference, over the 44 tasks answered by every setting and fully graded.

*Step 1: Claude Fable 5.1.* At `low` it scored 60.2% for $3.85 per task, at `medium` 62.1% for $4.77, and at `high` 62.5% for $6.10. The full move from `low` to `high` adds $2.25 per task and 2.3 points (95% interval 1.3 to 3.3). Most of it arrives early: `medium` over `low` was worth 1.9 points (0.6 to 3.1) for $0.92.

*Step 2: Claude Fable 5.2, run before its release.* The scores were 54.5% at $1.50, 55.0% at $2.20 and 57.7% at $4.86 for the same three levels. Here the middle step showed no measurable gain: 0.6 points, with an interval of -0.6 to 1.8. Reaching `high` gave 3.3 points over `low` and multiplied the cost by 3.2.

*Step 3: compare versions at equal effort.* Fable 5.2 cost 61% less than Fable 5.1 at `low`, 54% less at `medium` and 20% less at `high`. It also scored 5.8, 7.0 and 4.7 points lower at those levels.

*Step 4: note what the costs include.* They are model tokens only, at list prices, from usage records. The agent made 12 to 33 searches per task, but the harness's search and fetch tools carried no charge.